**`claude_ai_skill_plugins_scanning_enabled`**

This boolean in the Claude Compliance API's effective organization settings reports whether skills and plugins are scanned for security concerns when they are uploaded. It has one exception tied to roles: if a member's custom role does not include scanning, that member's own uploads are not scanned. The value is returned by this endpoint, which does not reflect limits from a member's role:

```
GET /v1/compliance/organizations/{organization_id}/settings
```